Exponential backoff seemed like the obvious patch. A developer at a furniture-catalog copywriting service wrapped the call that reads a past message in a retry loop, yet certain IDs return a 404 error on the tenth attempt just as on the first.

For a platform that offers Enterprise Frontier Safeguards (EFS) on Claude Platform, retrying doesn't fix this 404 in two cases:

* An access token can't read a message in the organization that carries the platform's customers' traffic.
* No key or access token can read a message from a workspace that is, or was, linked to a user profile. A past link counts, and changing credentials doesn't help.

The developer should stop looping in these cases. If the service holds the bucket, it looks for the message's Transcript there. If the customer holds the bucket, the customer reviews it.